A supermarket cooperative's rollout tool checks that a workspace exists before enabling Claude in its `#produce-orders` channel. For one member store, whose workspace sits inside the company-wide Slack group, the check says "not found" and the tool gives up.

The pre-check is the obstacle. In the Claude Tag API (beta, Claude Enterprise organizations only), a workspace owned only through a Slack Enterprise Grid returns `404` until it's set up, meaning until Claude Tag holds a settings record for it. That applies to filtering List Slack Workspaces by its Slack ID, listing its channels, and looking up a channel in it that isn't set up.

Calling Set Up Slack Channel with Slack's own workspace and channel IDs still works. It also sets up the workspace with no settings, and from then on the API treats that workspace like any other.